**Why a console-managed app may not reach its inference provider**

If Claude Desktop on third-party (3P) starts but can't connect to the organization's inference provider, and administrators manage its settings in the Enterprise Admin Console, the configuration download is worth checking. In that kind of deployment, the connection to the provider depends on a successful download, and the app repeats the download each time it launches. The address it downloads from is `api.anthropic.com`.